Occasional stream failures spread across a long conversation should not exhaust a retry budget, while an unbroken run of them should end the program. For the streaming Claude beta tool runner in TypeScript, a counter achieves this. It grows by one per failure, returns to zero with `attempt = 0` whenever a turn completes, and triggers a rethrow in `catch` at `attempt >= 2`. Success leaves through a `break` at the end of the `try` block. The enclosing statement is the unbounded loop `for (let attempt = 0; ; attempt++)`.